Disks are filling up on the virtual machines where a subtitling studio's agent operates its desktop editing software. The operations engineer wants to wipe the screenshot folders and assumes that Anthropic keeps its own copy of each session to fall back on.

He should not count on one. Claude's computer use tool is a client-side tool: screenshots, mouse actions, keyboard inputs, and any files involved in a session are captured and stored in the developer's environment, not by Anthropic. The studio has to archive whatever it wants to keep before cleaning up.

Since the application controls where and how this data is stored, computer use is eligible for zero data retention (ZDR), with restrictions applying to Covered Models. Anthropic does process the screenshot images and action requests in real time as part of each API call, and the API and data retention policy governs retention for those requests.